Mei leads a four-person backend team, and pull requests sit for a day before anyone gives them a first look. She wants Claude to comment when a pull request is opened, updated, reopened, or marked ready for review, from a file her team controls.

A Claude Code GitHub Action workflow does this by installing the `code-review` plugin and running its skill. It grants read access to contents, pull requests and issues, plus `id-token: write` for the action's default GitHub App authentication. On public repositories, it runs only on pull requests from branches in the same repository.

```yaml
name: Code Review
on:
  pull_request:
    types: [opened, synchronize, ready_for_review, reopened]
jobs:
  review:
    runs-on: ubuntu-latest
    permissions:
      contents: read
      pull-requests: read
      issues: read
      id-token: write
    steps:
      - uses: actions/checkout@v6
        with:
          fetch-depth: 1
      - uses: anthropics/claude-code-action@v1
        with:
          anthropic_api_key: ${{ secrets.ANTHROPIC_API_KEY }}
          plugin_marketplaces: "https://github.com/anthropics/claude-plugins-official.git"
          plugins: "code-review@claude-plugins-official"
          prompt: "/code-review:code-review --comment ${{ github.repository }}/pull/${{ github.event.pull_request.number }}"
          claude_args: '--allowedTools "mcp__github_inline_comment__create_inline_comment"'
```